A bike-share operator's incident-summary service has a shared Java utility that pretty-prints every inbound payload before handlers see it. The developer adding a handler for agent notifications has to decide which version of the payload to verify, and how to hand over the headers.

Verification of Claude Managed Agents (beta) webhooks in the Anthropic Java SDK takes two inputs, assembled with `com.anthropic.core.UnwrapWebhookParams.builder()`. `.body(rawBody)` takes the request body as received, never a re-serialized one, so the handler must capture it before the pretty-printer runs. `.headers(...)` takes a `com.anthropic.core.http.Headers` object, built from the request headers held as a `Map<String, List<String>>`.

```java
import com.anthropic.core.UnwrapWebhookParams;
import com.anthropic.core.http.Headers;

var params = UnwrapWebhookParams.builder()
    .body(rawBody)
    .headers(Headers.builder().putAll(requestHeaders).build())
    .build();

var webhookEvent = client.beta().webhooks().unwrap(params);
```

`unwrap` checks the signature and timestamp and returns the parsed event, or it throws `AnthropicWebhookException`.